Mei generates configuration for a newsroom's monitoring gateway, which routes requests by a long list of custom headers. Her merge script produced both `X-Team` and `x-team`, and one value came out with a trailing space. She wants a check that catches such problems before she registers the gateway for Claude spans.

The limits belong to the `headers` map of a Claude API telemetry destination, the OpenTelemetry endpoint registered with the beta `POST /v1/organizations/telemetry_destinations`. A destination accepts at most 20 headers. Each name is at most 128 characters, and two names can't differ only in case, so one of her pair has to go. Each value is printable ASCII, at most 4,096 characters, and can't begin or end with a space. Names and values together are limited to 16,384 bytes, which means 20 values of maximum length would not fit.